Security posture results, as the Compliance API returns them from `GET /v1/compliance/organizations/{organization_id}/security_posture`, can change when an end date comes. No edit to the organization's settings is needed for this to happen. Because the endpoint evaluates every control on each call, a request sent before the end date and one sent after it can return different results for an identical configuration. The arrival of an end date is one example of such a cause, not the only one.